**The `managed` block in the Claude apps gateway**

`managed` is the `gateway.yaml` block where a Claude apps gateway defines role-based access policies, keyed on identity provider (IdP) groups or email domain. The gateway evaluates the policies in order. By default it selects the first match and merges it onto the `match: {}` catch-all base. Someone who fits two role policies receives only the first, which means the second policy's deny rules have no effect. To apply every matching policy, set `policy_mode: layered` beside `policies`, which requires Claude Code v2.1.316 or later on every gateway replica.